**`admin.write_keys` (Claude apps gateway)**

`write_keys` is an optional array of `{id, key}` entries in the `admin` block of a Claude apps gateway's `gateway.yaml`. A request whose `x-api-key` header matches one of the entries can list, set, and delete spend limits. Two rules apply: each key value must be at least 32 characters long, and each `id` must be unique across both `read_keys` and `write_keys`.

```yaml
admin:
  write_keys:
    - { id: terraform, key: "${GATEWAY_ADMIN_WRITE_KEY_TF}" }
    - { id: ci,        key: "${GATEWAY_ADMIN_WRITE_KEY_CI}" }
```